After an admin changes someone's Claude cap, a solar installer's staff portal should show a confirmation panel with the saved value, currency and time. The front-end developer assumes a second fetch is needed.

The reply to `POST /v1/organizations/spend_limits` in the Claude Enterprise Spend Limits API already has those fields. A per-user override comes back as a `spend_limit` object. An example call that passes only `scope` and `amount` returns:

```json
{
  "type": "spend_limit",
  "id": "spl_01RsTuVwXyZaBcDeFgHiJk",
  "created_at": "2026-05-11T10:02:44Z",
  "updated_at": "2026-05-11T10:02:44Z",
  "scope": { "type": "user", "user_id": "user_01AbCdEfGh" },
  "amount": "75000",
  "currency": "USD",
  "period": "monthly"
}
```

The panel should parse `amount` as a decimal and divide by 100 for dollars, giving $750.00. `period` shows `"monthly"`, the only supported value, though code should treat it as an open set. The call needs an Enterprise Admin API key with `write:spend_limits` and is for Claude Enterprise organizations only.